**One capital letter turns end-user attribution back on in Claude Desktop**

An operations manager at a call center notices that Claude Desktop activity is no longer attributed to individual employees. The configuration still says `true`, so she suspects a fault elsewhere.

The value is fine, but the key's spelling is outdated. Claude Desktop v1.40609.0 (2026-08-27) deprecated the managed configuration key `enduserAttribution` in favor of `endUserAttribution`, written with a capital U. The lowercase spelling was accepted until October 7, 2026, 12:00 PM Pacific Time. After the cut-off, the key reads `false` and end-user attribution stays off.

Her administrator replaces this line:

```json
"enduserAttribution": true
```

with this one:

```json
"endUserAttribution": true
```

A case-insensitive search treats the two spellings as identical, so the check needs to be case-sensitive.